The plain-language check is a step in the client-letter skill, which drafts routine client correspondence in the legal-clinic plugin of Anthropic's claude-for-legal repository. It follows the standards kept in the clinic's config file, `~/.claude/plugins/config/claude-for-legal/legal-clinic/CLAUDE.md`. Under the check, sentences are short, jargon is left out, and the reading level target is enforced.